On a laptop in the back office of a cinema chain, a Python demo of a Claude support chatbot answers questions about loyalty points. The developer starts it the way Anthropic's customer support agent guide shows:

```bash
streamlit run app.py
```

Management wants moviegoers to use it live. The guide's examples are Python functions callable within an environment built on Streamlit, a Python framework, whereas deploying Claude for a real-time support chatbot requires an API service.

The approach has two steps. First comes an API wrapper: a simple layer around the code, made for example with Flask or FastAPI, that turns it into an HTTP service. Second comes a web interface: a user-friendly web UI through which moviegoers interact with the Claude-powered agent.